**Sublease summaries with Claude. Which points should I pull out?**

One example set has six categories:

- **Parties involved:** sublessor, sublessee and original lessor.
- **Property details:** address, description and permitted use.
- **Term and rent:** start date, end date, monthly rent and security deposit.
- **Responsibilities:** utilities, maintenance and repairs.
- **Consent and notices:** the landlord's consent and notice requirements.
- **Special provisions:** furniture, parking and subletting restrictions.

These are points you might want, offered as an illustration. What counts is that you identify the specific information your summaries need, because no single summary of an agreement is the correct one and Claude can struggle to decide what to include when it gets no clear direction.